**Choosing a git-based source for a Claude Code marketplace plugin**

The right type depends on what the `marketplace.json` entry points to. A GitHub repository written as `owner/repo` goes in the `repo` field of a `github` source. Any git repository reachable by URL goes in the `url` field of a `url` source. A single subdirectory of a repository, which Claude Code fetches through a sparse checkout, needs the `url` and `path` fields of a `git-subdir` source. All three types also accept `ref` and `sha`.

```json
"source": { "source": "git-subdir", "url": "<git repository URL>", "path": "<subdirectory>" }
```